# How to set up Claude Cowork for a renewal risk audit

A renewal risk audit scores each renewing account red, yellow, or green. These steps prepare Claude Cowork to run one.

**1. Add the Sales plugin if it is available.** If your admin manages plugins and Sales has not been made available yet, move on. The audit prompt does not depend on it.

**2. Open Customize → Connectors.** Connectors let Cowork work directly with your systems, and you control their permissions and access.

**3. Connect Salesforce.** This connector pulls the renewal book, ARR (annual recurring revenue), account owner, and any logged exec commitments straight from the CRM. Because the renewal date, ARR, and owner come from Salesforce as the authoritative source, the audit agrees with the forecast.

**4. Connect Gong.** For each account, Cowork uses Gong to read the last QBR (quarterly business review) and the sentiment of recent calls.

**5. Decide on Zendesk.** Zendesk is optional and is set up as a custom connector. Add it to have open and recently escalated support tickets count toward the risk score.

**6. Build a working folder.** Drag the files you will use into one folder and point Cowork at it. Typical inputs are a CRM export of the renewal book, a product-usage CSV, and last quarter's QBR notes. A folder might look like this:

```
Renewals / FY26-Q3
  q3-renewal-book.csv
  usage-90d-by-account.csv
  exec-commitments-open.md
```

The folder works in both directions. Cowork reads its inputs from there, and it writes the finished risk audit and the link to the published artifact back to the same place.